**I assumed Claude Tag would commit under my GitHub identity and slip past our review rules. Is that how it works?**

No. Claude Tag, the Claude that a team adds to a channel as @Claude, works on its own copy of the code and opens pull requests under its own GitHub account. Because the pull request comes from that account, your branch protection and your review rules apply to it. When you ask Claude to fix a reported bug in a connected repository, what you get is a draft pull request. The merge decision stays with a person: an engineer on your team chooses whether the change goes in.